A travel planner asks Claude, in the main conversation of his project, to look up a ferry timetable online. On his colleague's machine Claude does this directly, but on his it doesn't.

The difference can come from the app version. In Claude Desktop on third-party (3P), a project chat is the conversation where Claude starts threads, each a task of the project. With Claude Desktop 20.10192.0 or later, Claude can use Web Search and Web Fetch in the project chat itself, under the same settings as in a task. In an earlier version, Claude uses those two tools only in the project's threads. The planner can have the lookup done in a thread, or move to 20.10192.0 or later. Since the task settings apply there, the update gives the project chat the same web access that tasks have.